**Omit resource parameter**

**Omit resource parameter** is a **Bring your own client** setting that stops Claude Desktop from sending the OAuth `resource` parameter when users sign in to a managed MCP server. In an MDM or bootstrap configuration, the equivalent is `oauth.omitResource` set to `true`. Set it to **On** only if the identity provider rejects that parameter, as Microsoft Entra does with error `AADSTS9010010`.

Warning: the token's API is then named only through **Scope**, and Claude Desktop doesn't check that the scope belongs to this server. A scope of another API can produce a token for that API, which Claude Desktop sends to this server.